**Lookup by callback `state`: an unsafe pattern**

Lookup by callback `state` means taking the `state` parameter from the incoming URL and using it as a key to fetch the saved sign-in values. In Sign in with Claude (beta), this pattern is unsafe. Any browser that opens the link would retrieve the matching record, so a forwarded link can sign a user in as another person. The correct source for the expected `state` is the session of the browser that delivered the callback. The back end reads it from there and then compares it with the URL's value.